**Q: We've run everything out of the default Workspace since day one. We're on zero data retention. Can I flip on 30-day retention for it the way you would for any Workspace?**

No. The per-Workspace data retention setting in the Claude Console applies only to Workspaces other than the default one. Retention for the default Workspace is managed at the organization level, so it doesn't get this individual switch.

If your zero data retention organization has no other suitable Workspace, create a new one and turn on 30-day retention there. An Admin, Owner, or Primary Owner has to make the retention change. Requests to Covered Models such as Claude Fable 5.1 should then come from the new Workspace's API keys, and they succeed as long as your organization already has access to the model.